`RoleDigest` ties the role names of an Enterprise Frontier Safeguards (EFS) S3 storage stack to one organization id, user profile ID and bucket name. Its value is 20 lower-case hex characters, produced in bash or zsh:

```bash
printf %s 'anthropic-efs:<OrganizationId>:<UserProfileId>/<BucketName>' | sha256sum | cut -c1-20
```

A Mac without `sha256sum` uses `shasum -a 256`. A stack with a `UserProfileId` must get the value from this command. Without one, drop `<UserProfileId>` and the colon before it, or take the Claude Console's value. Anthropic cannot find the roles if the value is wrong.